Numeric values keyed by metric id are all that a repetition's record must contain in a hillclimb `state.json` (claude-api skill, schema v2). In the list below, neither entry states its number, so the array positions make them repetitions 0 and 1. Each entry is a `RepResult`: `scores` is mandatory, and `rep`, `status`, `explanation`, `model`, `perf`, `attachment` and `transcript` are optional.

```json
[
  { "scores": { "clarity": 8 } },
  { "scores": { "clarity": 6 } }
]
```